A school district's technology coordinator is an Owner of its Claude Enterprise organization. Teachers keep asking the superintendent, who is the Primary Owner, about getting access, and the coordinator wants those questions to come to his team.

He can set an internal help contact, the person or team inside the organization whom members contact about access, seats, and features the organization manages. Primary Owners and Owners on Claude Team and Enterprise plans can do this:

1. Find the Internal help contact section.
2. Enter an address in Email, such as the technology team's shared inbox.
3. Optionally, enter the person's or team's name in Name (optional), up to 100 characters.
4. Click "Save changes."

No confirmation email is sent, so he should check the address before saving. Teachers then see the team's contact in Settings > Account instead of the superintendent's name and email.